**Which required Claude API headers can I copy word for word from someone else's cURL command, with nothing of my own to fill in?**

Two of them have fixed values, and both are marked required on raw HTTP requests. `Content-Type` is set to `application/json`, and `anthropic-version`, which names the API version, is set to `2026-10-21`:

```bash
-H "Content-Type: application/json" \
-H "anthropic-version: 2026-10-21"
```

The other headers depend on you or on the request. `x-api-key` holds your own key for authentication. `anthropic-beta` holds beta feature IDs and is required when the request uses a beta feature. `anthropic-workspace-id` holds a `wrkspc_...` ID and is required for a key scoped to the whole organization, except on Admin API requests, which refuse it.